Keeping a collector token out of server request logs depends on where it sits in the Claude for M365 taskpane URL. In the line below, from a custom manifest for a direct-provider deployment of the Excel, PowerPoint, Word, and Outlook add-ins, the OpenTelemetry collector's address follows `?` and the credential follows `#`:

```text
https://pivot.claude.ai/?otlp_endpoint=https://otel-collector.example.com#otlp_headers=Authorization=Bearer%20<token>
```

The key that belongs after the `#` is `otlp_headers`, while `otlp_endpoint` stays in the query string.